Gardeners using a plant-care chat app talk to it all season, so its developer lets the Claude Messages API condense older turns. The resulting summary then travels unchanged at the top of request after request, and she wants it cached.

The condensing is threshold compaction (beta, header `compact-2026-01-12`, edit type `compact_20260112`). Once input tokens reach the trigger, the API returns a `compaction` block that holds the summary. This works with prompt caching: a `cache_control` breakpoint is allowed on the block itself. She adds it when passing the assistant message back:

```json
{
  "role": "assistant",
  "content": [
    {
      "type": "compaction",
      "content": "[summary text]",
      "cache_control": { "type": "ephemeral" }
    },
    { "type": "text", "text": "For the tomatoes we discussed..." }
  ]
}
```

The summarized content is then cached. To keep a system prompt cached across compactions too, give it a separate breakpoint at its end.